**Q: I thought connectors in Claude just return text. A coworker says she ticks off tasks on a board right inside the chat. Is that real?**

It is. Some connectors are interactive connectors: rather than only returning text, they can open live, interactive apps such as dashboards, task boards or design tools directly in your Claude conversation. You can work in them yourself, filtering data, checking off tasks or adjusting settings, without leaving the chat. Only some connectors offer this. Anything you do inside the interface uses the same permissions you granted when you connected the tool, so checking off a task there runs with the access you approved at connection time.